A platform administrator wrote a script to answer tool permission questions automatically for her team's unattended tasks. One task sat waiting for a decision anyway, and its status line gave no hint that her script had produced malformed output.

Her script is a Claude Code hook, attached to the `PermissionRequest` or `PreToolUse` event, and the task is a background session listed in agent view (`claude agents`, research preview). Before Claude Code v2.1.248, when such a hook printed an invalid answer and the session waited on a permission decision, the row showed only the pending request.

Claude Code v2.1.248 made the row name the hook event and the schema error. On that version or later, she opens `claude agents`, reads which of the two events failed and how the output broke the expected schema, and corrects the script.